**Q: Which chart types are fixed in an initiation report from the initiating-coverage skill?**

A: Four charts have prescribed formats in the quality checklist of the initiating-coverage skill, which belongs to the equity-research plugin in Anthropic's anthropics/financial-services repository. Revenue by product is drawn as a stacked area chart. Revenue by geography is drawn as a stacked bar chart. The sensitivity of the DCF (discounted cash flow) valuation appears as a 2-way heat map with color coding. The valuation football field is a horizontal bar chart. For the remaining charts in the report, the checklist's chart requirements ask that they be actual image files.